A security vendor has handed a publishing house the URL of its prompt-checking service, and the developer coordinating the rollout needs a plan for switching it on across the company's Claude Enterprise organization.

The feature is Inference hooks, and the vendor's HTTPS service is the AI security server that returns allow or deny verdicts. Configuration covers these tasks:

1. Allow Inference hooks for the organization.
2. Set up the AI security server and test it.
3. Choose what to check and how failures are handled.
4. Enforce verdicts.

For the checks, **Check prompts and tool calls** is on by default. **Validate tool calls** adds `tool_call` events, and **Check files** turns on `file` events for file checks, which are in beta. The developer should book time with an Owner or Primary owner, since only those roles hold the required `organization:manage` permission in claude.ai.